Whom to contact depends on where a problem lies. The app's team handles your account, data, or bill with the app, along with "(App) is in testing" (test users only), a repeating "Invalid OAuth request" after restarting from the app, and "Can't sign in to (app)," where switching accounts is another option. Claude support handles the Claude login and approval page, including "Authorization failed" or "Couldn't verify your browser" persisting after one restart from the app. "This link has expired or was already used" just needs a fresh start in the app. These messages come from Sign in with Claude, in beta.